**Q: We locked a setting for our "Contractors" directory group in Claude for Government, yet one contractor isn't getting the locked value. I figured a lock pins everyone in the group. What happened?**

A group lock doesn't keep anyone on that group's settings. It reaches only the people that the group's settings currently apply to, and just one group's settings apply to any given person.

Check whether this contractor also belongs to a higher-priority group that has any configuration. If so, Claude for Government applies that group's settings to them instead, and the Contractors lock does not apply. The higher-priority group doesn't need a value for the same setting, because any configuration is enough. A tenant administrator sets the group priority order on the Identity and access page.